**Q: When can I trust the plugin lists on an agent proxy profile update event?**

Check `plugin_ids_incomplete` on the `ccr_agent_proxy_profile_updated` activity from the Compliance API (`GET /v1/compliance/activities`). It shows whether `plugin_ids_added` or `plugin_ids_removed` may omit some plugins that changed on the Claude Code agent proxy profile. The lists may be incomplete for these reasons:

- A list was capped at 100 entries.
- A changed entry was not a plugin identifier.
- Plugins were added automatically when a credential was connected.
- What changed could not be determined.
- Both lists were left empty because the organization uses customer-managed encryption keys, or that is not known.

The flag is false when the update did not set the profile's plugins. Events recorded before these fields existed do not include it.